**The toolset's permission policy covers the tools I define myself too, doesn't it?** I put `BetaManagedAgentsAutoPolicy` in the toolset's `DefaultConfig` and then added a tool of my own that sends invoices. C#, Claude Managed Agents.

It doesn't cover them. Managed Agents (beta) treats approval differently for the two kinds of tool. A call to a tool in the agent toolset can pause for your approval under the `auto` permission policy. A custom tool, meaning one that you declare with `BetaManagedAgentsCustomToolParams`, runs without approval unless you set a `PermissionPolicy` on that tool itself.

As configured, your invoice tool runs unapproved even though the toolset uses `auto`. If you want approval to apply to it, give that `BetaManagedAgentsCustomToolParams` its own `PermissionPolicy`.